**Bash tool: several `tool_use` blocks in one response**

The Claude API bash tool (`bash_20250124`) isn't limited to one command per response. A supported model such as `claude-opus-5-6` can return several `tool_use` blocks at once, each naming a shell command for the developer's application to execute. The application should run them in order and in the same bash session. It then returns all of the results, as `tool_result` blocks, in one `user` message. The broader topic is called parallel tool use.